The tres-report-advisor skill of the TRES Finance plugin for Claude Code lists three reports for reconciliation and period-end work. Asset Roll Forward (`ASSET_ROLL_FORWARD`) is an asset quantity roll forward with a safety check. Ledger Reconciliation (`RECONCILIATION_LEDGER`) is the full on-chain vs. book reconciliation, in 5 layers. Revaluation covers unrealized gains, mark-to-market and impairment, and its API type, the identifier used to generate it programmatically, is spelled `REEVALUATION`.